Estimating from your own documents is the method Anthropic recommends for pricing a Claude summarization job, because output length varies by document and by run. It has four steps:

1. Summarize a few of the documents you plan to process.
2. Multiply the token counts of each response by the model's rates on the Pricing page.
3. Average those costs.
4. Scale the average up to the full number of documents.